**Why are the "from" and "to" versions identical on this skill event?**

*Looking at `claude_skill_served_version_updated` from Claude's `GET /v1/compliance/activities`. One record has the same number before and after, and another has no "before" at all. Bug?*

Neither is a bug. This activity records updates to a skill's served version, meaning the version members get. `to_skill_version` holds the number after the update. The optional `from_skill_version` holds the earlier number, and it matches `to_skill_version` if that version was already being served. It is unset if the skill had no served version or the number couldn't be read. The `trigger` field gives the cause (`"library_publish"`, `"manual"`, `"save"` or `"unspecified"`), and `scope` (`"organization"`, `"personal"` or `"unspecified"`) says whose skill it is. Skills working as plugins log `claude_plugin_served_version_updated` instead.